**Q: I've always installed global npm packages with sudo. So for Claude Code it's `sudo npm install -g` and the package name, right?**

Leave out the `sudo`. Running the npm install of Claude Code with `sudo` causes file-permission problems later. The npm route itself is supported, provided you have Node 18 or later, and the command is:

```
npm install -g @anthropic-ai/claude-code
```

Confirm that it worked with `claude --version`.

npm isn't the only way to get Claude Code into a terminal. You can also run `curl -fsSL https://claude.ai/install.sh | bash` on macOS, Linux or WSL, `irm https://claude.ai/install.ps1 | iex` in Windows PowerShell, or `brew install --cask claude-code` with Homebrew.